A postcard-mailing startup gives its Claude agent a way to order prints, and remembers finished orders in an in-memory dictionary that vanishes on each deploy. The team now wants the C# worker to resume after disconnects.

In Claude Managed Agents (beta methods under `client.Beta`), the function that runs custom tools, the client-side actions that an agent requests, needs two writes to storage that outlives the client. It stores the call's ID before the tool starts and the output before the result is sent. `SaveStarted`, `SaveOutput` and `RunCustomTool` below are the team's own code.

```csharp
Task Run(BetaManagedAgentsAgentCustomToolUseEvent call)
{
    SaveStarted(call.ID);
    string text = RunCustomTool(call.Name, call.Input);
    SaveOutput(call.ID, text);
    return client.Beta.Sessions.Events.Send(session.ID, new()
    {
        Events =
        [
            new BetaManagedAgentsUserCustomToolResultEventParams
            {
                CustomToolUseID = call.ID,
                Content = [new BetaManagedAgentsTextBlock { Text = string.IsNullOrEmpty(text) ? "(no output)" : text }],
            },
        ],
    });
}
```

Both writes must exist before any reconnect logic is added, because a call whose result failed to send looks as if it is still waiting.